A software architect at an insurance firm has sketched two designs for a new AI system on a whiteboard. One uses a single AI worker that does everything. The other uses several that are coordinated with each other. He has no method for deciding between them.

Anthropic's guide "Building Effective AI Agents: Architecture Patterns and Implementation Frameworks" addresses this choice. It covers three things. The first is real-world use cases. The second is architecture patterns, meaning ways of structuring an agent system, which range from single agents to multi-agent orchestration, where several agents are coordinated. The third is a decision framework for matching the right pattern to a use case. His two sketches correspond to the two ends of that range of patterns, and the decision framework is the part of the guide meant for picking one. The guide is on claude.com and is listed as a 63-minute read.